**Q: Our marketplace shows up fine in Claude Desktop on 3P, but nothing auto-installs. I pinned it with the short hash from my git log. What gives?**

The short hash is a likely cause. A plugin marketplace is a `marketplace.json` catalog that you add as an entry in your configuration, and when its plugins don't install or update automatically, the first thing to check is that the entry has a valid pin if it needs one.

Three mistakes can make an entry behave as `"available"`:

- a shortened commit SHA
- `manifestSha256` set on a git source
- `ref` set on a `url` source

In your case, replace the shortened SHA with the full commit SHA. Then check the entry for the other two mismatches, since either one can have the same effect.